**Troubleshooting: approval behavior in the SDK computer toolset (beta, Python and TypeScript)**

These entries cover a desktop driver built on the computer toolset in the Claude SDKs. `confirm` is the approval callable passed to the driver's constructor.

**The constructor raises a configuration error.**
Check whether the driver implements `type`, `key`, or `hold_key`. Any of these keyboard tools makes `confirm` mandatory. Either pass one, or turn those tools off through `configs`. With a driver class named `MyDesktop` and a `display` object, passing it looks like this:

```python
desktop = MyDesktop(display, confirm=confirm)
```

```typescript
const desktop = new MyDesktop(display, { confirm });
```

The callable takes a `BetaComputerConfirmContext`, imported from `anthropic.tools.computer` in Python and from `@anthropic-ai/sdk/helpers/beta/toolsets` in TypeScript. The context's `member` is the tool name, its `input` is the call's input, and the function answers with a boolean.

**Clicks run and nobody is prompted.**
The SDK has no prompt of its own. A driver with no `confirm` runs every call, clicks included, and a driver with one runs whatever it approves. Each tool you implement starts out enabled. A person is consulted only if your `confirm` code asks one.

**The run keeps going after a person says no.**
That is the intended behavior: refusal yields an error result for that call and does not end the run. When the refused tool is `type`, the text Claude reads is `The user did not grant permission to run 'type'. Do not retry it unless the user asks you to.`